Before syncing a whole folder of Claude Managed Agents definitions, an engineer at an elevator-maintenance company wants to predict which files will be picked up. Several have neutral names such as `cloud.yaml` and `notes.yaml`.

When `ant apply` (Anthropic CLI, `ant` 2.18.0 or later) walks a directory, content and location can each identify a resource. It applies a file with a top-level `type:` key, and a file sitting directly in `agents/`, `environments/`, `memory_stores/`, `vaults/` or `deployments/`. It also applies any directory holding a `SKILL.md`, which makes that directory a skill.

```
environments/cloud.yaml      # location
memory_stores/notes.yaml     # location
misc/team.yaml               # content: top-level type: vault
skills/pr-summary/SKILL.md   # skill directory
```

Filenames are a further route: a name that is or starts with `agent`, `environment`, `memory_store` or `deployment` counts too. Running with `--dry-run` prints the plan and changes nothing, which confirms the prediction.